**Theming guidance in the `build-mcp-app` messaging reference**

The `build-mcp-app` skill in Anthropic's `mcp-server-dev` plugin recommends a theming pattern for MCP app widgets built on `@modelcontextprotocol/ext-apps`. The widget toggles a `.dark` class on the document root from the host's `theme`, both inside `onhostcontextchanged` and once after `connect()`. Colors live in CSS custom properties with a `:root.dark {}` override block, and `color-scheme: light | dark` is set so native form controls follow.

```js
const applyTheme = (t) =>
  document.documentElement.classList.toggle("dark", t === "dark");

app.onhostcontextchanged = (ctx) => applyTheme(ctx.theme);
await app.connect();
applyTheme(app.getHostContext()?.theme);
```